An aquarium hobby site has Claude write care sheets for several thousand fish species as one background job. The volunteer editor can only import them next month, so the developer asks how long the work will wait around.

Two clocks run on a Message Batch, the group of requests submitted to Claude's Message Batches API. The first covers processing: if it does not complete within 24 hours, the batch expires. The second covers downloads: results are available for 29 days, and that count starts when the batch is created, not when it finishes. Past day 29, the developer can still view the batch, but its results can no longer be downloaded.

For the aquarium site, the practical step is to fetch the care sheets soon after processing ends and keep them in its own database until the editor is ready.